**Q: I remember that Always allow on an SSH host was only saved for ordinary managed MCP tools, never for the Microsoft 365 write tools. Still true?**

That depends on your version of Claude Desktop on 3P. Starting with Claude Desktop 20.10192.0, the app can keep **Always allow** for later Code sessions on an SSH host for tools of `managedMcpServers` servers, and that rule leaves out a built-in connector's write tools.

In Claude Desktop 20.24353.0 or later, the app also keeps **Always allow** on an SSH host for the write tools of the built-in Microsoft 365 connector. It does so only for the write tools that offer that choice in their approval prompt.